`/transcript` is the command in the VideoDB plugin for Claude that gets the transcript of a video or audio file. The file is identified by a YouTube link, URL or m- id, and the listed options are timestamps, speakers, the subtitle formats srt and vtt, or an instruction such as "translate to Spanish".

```
/videodb:transcript <YouTube link, URL or m- id> [timestamps | speakers | srt | vtt | "translate to Spanish"]
```